An engineering manager faces a security review of many production systems spread over dozens of code repositories. Before estimating the staff and time, he looks for a real case of an AI model being used on a job of that size.

Booz Allen offers one. The company took part in Anthropic's earlier limited-access program for Claude Mythos models. Using Claude Mythos Preview, one Booz Allen analyst reviewed eight production systems across 138 repositories in twelve days. Booz Allen says that a review at that scale would otherwise have taken several months with a larger team.

The manager should note that the several-month comparison is Booz Allen's own estimate. The model in this case was Claude Mythos Preview, while the model that Anthropic announced for AWS GovCloud (US) on November 30, 2026 is Claude Mythos 5.2.